A family name alone does not reveal how cheaply a Claude model reads cached tokens; the version matters. Claude Fable 5 and Mythos 5 pay 0.1x base input, whereas the 5.1 and 5.2 versions of both families pay 0.025x (these Mythos models have limited availability). Claude Opus 5 and Sonnet 5 pay 0.1x, whereas their 5.5 and 5.6 versions pay 0.05x. Haiku models and every remaining model stay at 0.1x. These ratios are the prompt caching multipliers for cache hits and refreshes.